Switching a turn from a blocking call to a streamed one leaves your handling of Claude API cache diagnostics unchanged. In the Anthropic Python SDK example below, `client` is an `anthropic.Anthropic()` instance, `r1` is the previous response (its request included `diagnostics`), `SYSTEM` is the same system prompt, and `messages` holds the earlier turns plus the new user message.

```python
with client.beta.messages.stream(
    model="claude-opus-5-6",
    max_tokens=1024,
    cache_control={"type": "ephemeral"},
    system=SYSTEM,
    messages=messages,
    diagnostics={"previous_message_id": r1.id},
) as stream:
    for text in stream.text_stream:
        print(text, end="", flush=True)
    r2 = stream.get_final_message()

diagnostics = r2.diagnostics
```

Check `diagnostics` for `None`, then `cache_miss_reason` for `None`, then read its `type`. The message holding the result comes from `stream.get_final_message()`.